**Questions and answers on reviewing a spec with the write-spec skill**

The write-spec skill in Anthropic's product-management plugin guides the writing of feature specs and product requirements documents (PRDs). These answers cover points that a reviewer can check.

*Can a stakeholder skim the document?* That is the intent. The skill tells Claude to use markdown with clear headers and to keep the spec scannable, so that a busy stakeholder who reads just the headers and bold text still gets the gist.

*Are non-goals optional?* The skill recommends explicit non-goals, meaning things declared out of scope, in every spec. It ranks them as important as goals because they prevent scope creep during implementation. It also asks that "v1" be clearly separated from "v2".

*How does a reviewer tell whether an item belongs?* The recommended check is to review the spec against the original problem statement and ask whether everything serves it. Good ideas that are not in scope go into a "parking lot".

*What happens when the team cannot resolve an unknown?* The skill advises time-boxing investigations, which means setting a fixed limit on them. Its example rule is "If we cannot figure out X in 2 days, we cut it".

*Should acceptance criteria say how the feature is built?* They should not. Acceptance criteria are the statements used to verify a requirement, and the skill wants them specific about expected behavior rather than implementation. It adds that each criterion should be independently testable.